To learn where a table's data comes from and where it goes next, an engineer follows its lineage upstream and downstream, sometimes down to individual columns. To judge the condition of the data, the engineer profiles the table. Among Claude plugins, Astronomer Data Agents lists both tasks as key capabilities: upstream and downstream lineage tracing, column-level lineage included, and table profiling with data quality scoring.